Chloe, a solutions engineer, has written a setup guide from memory and is about to publish it. She knows the product so well that she may have skipped a step without noticing, and she wants a way to catch that before customers do.

Among the knowledge base writing best practices in the `/kb-article` skill, found in the customer-support plugin of Anthropic's knowledge-work-plugins repository, is the instruction to test articles. The skill names two ways: "follow the steps yourself or have someone unfamiliar with the topic follow them."

Chloe can open the product and work through her guide line by line, doing only what the text says. Alternatively, she can hand the draft to a colleague who has never done this setup and see where that person gets stuck, then fix those spots in the article.